**Skill delivery during an eval**

Skill delivery is the way a skill or instruction file reaches the model while a Claude app is being evaluated, and it determines what an eval hill-climb measures. Appending the file directly into the system prompt isolates one question: is the content good? Loading it through the app's real skill-discovery path adds a second question: does the model find and use it? Both setups are valid. The `/claude-api hillclimb` workflow asks the user which one they want and checks that the eval runner matches.